**We manage Claude Tag's Slack workspace with the Anthropic Terraform provider. What does the grid channel entry under the reply mode sources actually contain, and what do its IDs look like?**

On the `anthropic_beta_claude_tag_slack_workspace` resource, `sources.reply_mode.slack_grid_channel` has a single read-only attribute named `slack`. It holds Slack's own identifiers for the channel under another workspace, in two read-only Strings.

The first, `channel_id`, is Slack's identifier for the channel. It starts with `C` or `G`, as in `C0456EFGH`. The second, `workspace_id`, is Slack's identifier for the workspace the channel is in. It starts with `T`, as in `T0123ABCD`. Their full paths are `sources.reply_mode.slack_grid_channel.slack.channel_id` and `sources.reply_mode.slack_grid_channel.slack.workspace_id`.